**The Claude Code memory cap didn't take effect or didn't update**

If commands on Linux or WSL run with no memory cap, the memory cgroup that Claude Code uses to apply it may have failed to set up; the debug log explains why.

```bash
claude --debug
```

Fixing the setup, or editing or removing the value, changes nothing in the running session. Claude Code keeps whichever on or off result its first started process produced, including an off caused by an off value, until you launch `claude` anew. The variable in question is `CLAUDE_CODE_TOOL_MEMORY_LIMIT`, which needs v2.1.233 or later.